**Claude Opus 5: one context size, steady behavior**

Claude Opus 5 has a context window of 1M tokens, and that figure is both the default and the maximum. The context window is the amount of text the model can work with at once. Three abilities stay consistent throughout it: instruction following, tool calling and reasoning. Long-context work is one of the areas where Claude Opus 5 improves on Claude Opus 4.8.